Nadia finished writing and registering her notification tool an hour ago, but her breakout in Anthropic's agent-sdk-workshop still offers only the knowledge tools. She has rechecked the Python function, its server and its `TOOL_CATALOG` entry, and all three are correct.

One step remains. A breakout picks up tools by category, through the `TOOL_CATEGORIES` list in its own `config.py`. Nadia registered her Agent SDK tool under a new category, `"notifications"`, so that name has to be added to the list:

```python
TOOL_CATEGORIES = ["knowledge", "notifications"]
```

The entries are category names, the same keys used in `TOOL_CATALOG` in `02-breakouts/_shared/tool_library.py`, and not full tool names such as `mcp__notifications__send_slack_message`. After saving the file she re-runs the breakout, and the tool is live. The same edit works in any breakout's `config.py`.